Many of the names in a small print shop's records ordered only once or twice: a batch of flyers, a pair of banner jobs. The owner wants to know which of them have drifted away, but a history that short shows no habit to compare against.

The review-reputation skill in Anthropic's Small Business plugin handles these customers separately. Its usual method takes the median gap between a customer's own orders as their normal interval, and that method applies only to customers with three or more orders or jobs. With fewer than three, there is no rhythm to measure.

For those customers, the skill tells Claude to compare the current gap to the business's median interval instead, and to label them as an estimate in the report. The print shop owner can then tell which entries rest on a customer's own history and which borrow the shop's typical interval.